A manual run, in Claude Managed Agents (beta header `managed-agents-2026-04-01`), is a trigger of a scheduled deployment started through `POST /v1/deployments/{deployment_id}/run` and not by its cron schedule. It leaves a deployment run record, the per-attempt audit entry, whose `trigger_context.type` is `"manual"`. It does not produce any `deployment_run.*` webhook event, because those events report the started, succeeded and failed outcomes of scheduled runs only. The record can be read by listing runs, as in this Python example.

```python
client.beta.deployments.run(deployment.id)

for run in client.beta.deployment_runs.list(deployment_id=deployment.id):
    print(run.created_at, run.session_id or run.error.type)
```